A sales team's internal tool lets staff search old pitch decks and PDF brochures stored as page screenshots. A new maintainer sees `voyage-multimodal-3` in the Python code and has two requests waiting: shrink the stored vectors, and add demo videos to the search.

`voyage-multimodal-3` is an embedding model from Voyage AI by MongoDB, the provider covered in Anthropic's embeddings guide, since Anthropic has no embedding model of its own. It vectorizes interleaved text and content-rich images, such as screenshots of PDFs, slides, tables, and figures, which matches the existing collection. It has a 32,000-token context length and is called with `multimodal_embed()` instead of `embed()` in the `voyageai` package.

Both requests point to its successor. `voyage-multimodal-3` offers only 1024 dimensions and is the previous generation of `voyage-multimodal-3.5`. The newer model includes video support and offers 256, 512, and 2048 dimensions alongside its 1024 default.